An enablement lead at a design agency wants to plan her next training session around what colleagues actually do with chat projects and artifacts. She asks Ravi, the agency's Rust developer, for the activity records. Ravi guesses at a `projects()` method directly on the analytics resource, and his code does not compile.

Project activity is nested deeper in the Anthropic Rust SDK. The call is `client.organization().analytics().apps().chat().projects().list(ProjectListParams)`, which sends `GET /v1/organizations/analytics/apps/chat/projects` and returns `Page<AnalyticsProjectActivity>` when awaited. Artifact activity hangs directly off `analytics()`: `client.organization().analytics().artifacts().list(ArtifactListParams)` sends `GET /v1/organizations/analytics/artifacts` and returns `Page<AnalyticsArtifactActivity>`. In both cases the method chain mirrors the URL segments.

```rust
// project_params: ProjectListParams
client.organization().analytics().apps().chat().projects().list(project_params).await

// artifact_params: ArtifactListParams
client.organization().analytics().artifacts().list(artifact_params).await
```